**Is the move from our cloud provider to Claude Enterprise all-or-nothing for Claude Desktop? Also, a tester saw a message about "your other Claude setup" and asked what that is.**

You have two options, and as the administrator you pick one of them. You can move everyone to Claude Enterprise, or you can let each user switch between your cloud provider and Claude Enterprise at sign-in. As for the message, the Claude Desktop app running on your cloud provider is called Claude (third-party). Once the move has happened, Claude Desktop's own messages refer to that same setup as `your other Claude setup`, so your tester was reading about the cloud provider setup they used earlier.